A marathon organizer's C# chatbot deploys cleanly, then fails on the first runner's question. The cause is a typo in `ANTHROPIC_PROFILE`, and the error handling around client creation never fired.

C# SDK v13 looks for a credential when the client is first used. A profile name that doesn't exist therefore throws from the first request instead of the constructor, and the error handling belongs around that request.

When the code passes no credential, the client takes the first match in this order: `ANTHROPIC_API_KEY`, `ANTHROPIC_AUTH_TOKEN`, `ANTHROPIC_PROFILE`, the workload identity federation variables, and finally the active profile on disk. An empty value in either of the first two counts as unset. If both of them are set, the key is used and one warning goes to stderr.